An `@` before the snapshot date, as in `claude-haiku-4-5@20251001`, marks an ID for a model older than Claude 4.6 on Claude Models on Google Cloud (Google managed). The same model is written `claude-haiku-4-5-20251001`, its ordinary Claude API ID, on Claude Models on Google Cloud (Anthropic managed). No such rewriting applies to Claude 4.6 and later models, whose Claude API IDs are used on both offerings.